Early in a Claude Code background session, an attempt to change a file in the main checkout can be refused. This happens in sessions that Claude isolates, during the time before Claude has moved the session into its git worktree, and it covers main checkout paths beneath the current directory. The tools that decline those paths are `Edit`, `Write`, and `NotebookEdit`.